A caterer is assembling supplies for a wedding reception through a supplier's shopping assistant. The chafing dishes she usually orders have sold out, and she worries the whole plan will stall on them or be built around something she cannot get.

In Anthropic's anthropics/commerce-agents repository, the shopping agent's `planning-goals` skill tells Claude to plan nothing around an out-of-stock item. It leaves two routes for the affected step. Claude can give the step the in-stock option, such as a different chafing dish that is available. Or it can note that the item is unavailable while the other steps go ahead. Either way, the caterer's linens, glassware and serving steps continue, and the sold-out dish does not become part of what the plan depends on.